Semantic search in Claude Academy matches pages to the meaning of a query, not just its keywords. While it's active, a line under the search box reads "Search finds the most relevant pages for what you're looking for." The search text is then sent, as it is typed, to Google Cloud, one of Anthropic's service providers, and the result is used to rank pages. Anthropic doesn't log that text or save it to a database. The search service does hold recent searches in memory so repeats are answered faster.